**Worked example: from an alerting Datadog monitor to a log breakdown**

This walk-through uses endpoints from the datadog-api skill in Anthropic's claude-tag-plugins repository. An engineer wants to know which of team `foo`'s monitors are alerting and what the `web` service's error logs show.

First comes a faceted monitor search: `GET /api/v1/monitor/search` with `query` set to `status:alert team:foo`. The response holds `monitors[]` and `metadata`. For results per alert group, `GET /api/v1/monitor/groups/search` runs the same search, and `GET /api/v1/monitor/{id}` fetches one monitor. A plain listing comes from `GET /api/v1/monitor`, where `group_states` can be `all`, `alert`, `warn` or `no data`.

Next the engineer writes a log query, `service:web status:error @http.status_code:>=500`. Here `service` and `status` carry no prefix because they are reserved fields, as are `host` and `source`. The `@` on `http.status_code` marks a log attribute. The query goes to `POST /api/v2/logs/events/search`:

```
{"filter":{"query":"service:web status:error @http.status_code:>=500","from":"...","to":"...","indexes":["main"]},"sort":"-timestamp","page":{"limit":50,"cursor":"..."}}
```

`GET /api/v1/logs/config/indexes` lists the log indexes with their retention and filters.

To count logs instead of reading them, the engineer posts to `/api/v2/logs/analytics/aggregate`, which buckets logs by facet:

```
{"filter":{...},"compute":[{"aggregation":"count"}],"group_by":[{"facet":"service","limit":10,"sort":{"aggregation":"count","order":"desc"}}]}
```

Swapping the `compute` entry for `{"aggregation":"avg","metric":"@duration"}` averages the duration attribute. The available aggregations are `count`, `cardinality`, `avg`, `sum`, `min`, `max`, `median`, `pc75`, `pc90`, `pc95`, `pc98` and `pc99`.